Spotting changes in ad accounts is the job of account-changes, and bringing in off-platform spend falls to add-missing-data. Spend against plan is handled by budget-pacing, a single view of a client by client-setup, and ad images by creative-review. The morning check is daily-check, while the read-only sweep across all clients is portfolio-check. All seven are named among the contents of one Claude marketplace listing, the Whatagraph Marketing plugin.